Effort levels, which set how much a model thinks and how many tokens it uses, keep the same ranking across Claude models. The ranking does not guarantee equal thinking, though, because the amount of thinking at a given level can vary from one model to another. A value chosen through testing on Claude Fable 5.1 or Claude Opus 5.5 should therefore not be copied to Claude Fable 5.2. Run the comparison of levels again on the new model, using your own evals.